Rosa, operations director at an architecture firm, wants to count how often staff bring Claude into meetings to take notes. So far she has relied on a monthly survey that few people answer.

The Compliance API activity feed gives her the count without a survey. It records a `meeting_assistant_started` activity when the Claude Meetings assistant was started for a meeting on a member's behalf, to join as a separate participant and write its notes to a Claude project.

```
GET /v1/compliance/activities?activity_types[]=meeting_assistant_started
```

Each record's `meeting_assistant_id` is the tagged ID of that run of the assistant, such as "mtas_01HX...", so she can count distinct runs. A started record can also describe a start that failed, in which case `claude_project_id` may be absent. Results are paginated, so her export keeps requesting pages until `has_more` is `false`.